**Parallel sessions and subagents compared**

Anthropic's AI-native SDLC playbook (August 21, 2026) describes two mechanisms that help one engineer drive several streams of work with Claude Code.

| | Parallel session | Subagent |
|---|---|---|
| What it is | Another full Claude Code instance | A scoped helper inside a single session |
| Isolation | Its own git worktree | Its own context window and tool limits |
| Work it suits | A separate task | Jobs that recur across tasks, such as verifying that the app runs as expected |
| Effect | More tasks in flight per engineer | Each session stays focused on its own task |

Parallel sessions know nothing about one another. The engineer steering them is the only thing they share.

The playbook lists what has to be in place first. A CLAUDE.md is the prerequisite, since all sessions read it. A git repository is needed because worktrees supply the isolation. Permission settings must be tuned so that sessions are not waiting on approval prompts for commands the organization considers safe. A test feedback loop also helps, because a session that can verify its own work needs less supervision.

The same concern about waiting shapes the playbook's advice on hooks, the deterministic checks that run on each matching action. A hook that asks a human for approval belongs with the gates in the Deploy stage, because a prompt during the build returns a person to the critical path of every parallel session. Build-phase hooks should be fast and scoped to the changed file, and heavier checks such as the full test suite belong at the commit or the PR.

According to the playbook, the engineer's job in this model shifts to orchestrating, and eventually to building and monitoring loops.